`get_bioactivity` is the ChEMBL connector tool that lets Claude retrieve quantitative activity measurements for compound-target interactions from EMBL-EBI's ChEMBL database. The measurements include IC50, EC50, Ki, and Kd values. Along with the numbers, the tool returns assay descriptions, pChEMBL scores, confidence ratings, and literature references from peer-reviewed journals. It is one of six primary tool calls that the connector provides.